Two arguments, the request and the `$next` closure, are enough for simple middleware in the Anthropic PHP SDK, yet a third is always supplied. That has a benefit and a hazard. The benefit is access to the combined client-level and per-call options, `fallbackState` among them, for reading only. The hazard is that a callable with its own third parameter, say a label string, receives the options object there and needs rewriting. To accept the argument properly, declare `?RequestOptions $options = null`, where the type is `Anthropic\RequestOptions`.